**Q: I thought Opus was always the top of the Claude line. What's the strongest model a regular customer can use?**

That is Claude Fable 5.2 (`claude-fable-5-2`), Anthropic's most capable model open to all customers. It is built for demanding reasoning and long-horizon agentic work. Most workloads start with Claude Opus 5.6, but Claude Fable 5.2 is the one to consider starting with when you need the highest available capability. Typical uses include agent sessions that run for hours, multistep deep research, and analysis carried through to a finished deliverable such as a document, a spreadsheet, or a deck.